**Q: Docker Compose stack for self-hosted Claude Managed Agents. The agent needs our repo plus a spreadsheet, and I want its report back. Options?**

For input, attach the Git repository to the session, and attach the spreadsheet with the Files API. Both routes work on Docker Compose and on Kubernetes.

For output, you have three choices. The agent can upload the report, it can commit the report and run `git push`, or you can download the session's outputs with the Files API.

What you can't do is fetch an arbitrary path from `/workspace`, the sandbox's working directory, because no API serves it. Decide on the output route before the run. If it's an upload or a push, include that step in the agent's instructions.